A one-time approval dialog can appear in Claude Desktop on 3P when a bootstrap server delivers the Microsoft Foundry resource name, Entra ID tenant ID or client ID. Whether users see it depends on how the server's address, `bootstrapUrl`, got to the device. The consent-requiring keys involved are `inferenceFoundryResource`, `inferenceFoundryTenantId` and `inferenceFoundryClientId`. A bootstrap server is one of three routes for setting the tenant ID, client ID and `inferenceFoundryAuthFlow`; an MDM profile and the Enterprise Admin Console are the other two, and values set there need no approval.